The workshops at Code with Claude: Extended Tokyo (11 June 2026) were described by Anthropic as the same hands-on sessions it uses to train its own technical staff, adapted for attendees. Participants were to ship their first managed agent, give it memory, write evals (evaluations) that move the score, and compose multi-agent systems. The billing ended with putting it all to the test in a live agent battle.